**How do I link a conversation reset to the `/clear` that caused it, and can I sort by its timestamp?**

In the TypeScript Agent SDK, `SDKConversationResetMessage` (`type: "conversation_reset"`) is the message emitted when a session's conversation is replaced. For the link, read `user_message_uuid`: it equals the `uuid` of the user message that carried the `/clear`, so you can match the reset to that message. As for sorting, don't. The `timestamp` field gives the time of the reset as an ISO 8601 string in UTC, and it is meant for display, not for ordering messages. Both fields are optional and require Claude Code v2.1.281 or later, so your code should cope with their absence.